**`background_tasks` and `session_crons` on `SubagentStopHookInput`**

In the Claude Agent SDK for Python, `background_tasks` and `session_crons` are optional fields of `SubagentStopHookInput`, the input for `SubagentStop` hook events. `background_tasks` is a `list[BackgroundTaskSummary]` covering in-flight background work. `session_crons` is a `list[SessionCronSummary]` covering session-scoped scheduled tasks. Although the event concerns a subagent, both lists describe the parent session.

```python
background_tasks: NotRequired[list[BackgroundTaskSummary]]
session_crons: NotRequired[list[SessionCronSummary]]
```